**Zero data retention and a feature's storage needs**

Zero data retention (ZDR) is possible for a Claude API feature only in relation to what that feature must store. A feature that works without storing customer prompts or responses might be eligible, though eligibility is not automatic. Other features cannot function without storage. For these, Anthropic designs for the smallest possible retention footprint and keeps only what is technically necessary for the feature to work.